**Q: Beta plugins caller here. Upgraded the TypeScript SDK to 1.21.0 and some Beta-prefixed error types are gone. Renamed or removed?**

They were renamed and moved. In version 1.21.0 of the Anthropic TypeScript SDK (2026-12-14), the errors and details types for six codes lost their Beta prefix and moved out of the beta namespace:

- `plugin_name_taken`
- `registration_pending`
- `scan_failed`
- `scan_pending`
- `skill_name_taken`
- `unsupported_charset`

Update your references to the unprefixed names outside the beta namespace. One thing really was removed for beta callers: a plugin installation setting's target no longer has an `organization_member` variant, so drop any code that builds or handles it. These changes came with the release's support for plugins and plugin marketplaces outside beta.